Don't ask is the Claude Code permission mode to choose whenever no human is around to approve prompts. CI pipelines, scheduled jobs, and overnight batches are typical cases. The mode auto-denies anything that would otherwise prompt, and that is its purpose: the pipeline keeps moving and does not hang on an approval that no one is there to give.